**Why one lawyer is asked a question and another is not**

Two friends compare notes. Sam, who works in-house, runs a privacy drafting command and it simply proceeds. Leila runs the same command and is first asked which matter the work belongs to.

The difference is a setting. The `pia-generation` skill, which writes Privacy Impact Assessments in the privacy-legal plugin of Anthropic's anthropics/claude-for-legal repository, checks `## Matter workspaces` in the practice-level CLAUDE.md. When `Enabled` is `✗`, the default for in-house users, the skill uses practice-level context and the matter machinery stays invisible. That is Sam's setup.

Leila has the setting enabled but no active matter, so the skill asks her to choose. She can switch to a matter:

```
/privacy-legal:matter-workspace switch <slug>
```

Or she can say `practice-level`.